A developer writing a tutoring platform's backend in TypeScript configures the agent so the server judges each tool call. The type checker flags the new setting as invalid, and the developer suspects the API does not support it.

The setting is the `auto` permission policy of Claude Managed Agents. In the Python, TypeScript and Ruby SDKs, it is passed in the same shape as the JSON: an untyped dict, an object literal or a hash.

```json
{
  "type": "agent_toolset_20260401",
  "default_config": { "permission_policy": { "type": "auto" } }
}
```

Python and TypeScript type-check `{"type": "auto"}` only from the SDK release that adds it, so an older installed release can produce this complaint. The wire API accepts the value regardless of what the local types say. Moving to a release that includes the policy clears the type error.